An `error` event is one way that a Claude Sonnet 5.6 stream can end when the Messages API request uses structured outputs or strict tool use. It can close a stream in which a tool call was left without its `content_block_stop` event. A call in that state is unfinished, so your code must neither execute it nor include it in the next request. These streams also carry output in larger pieces, and up to 30 seconds can separate one event from the next. Raise any short idle timeout so that your client doesn't give up during such a pause.